Following his company's naming habits, a developer on a Claude-powered wine-pairing app is about to rename `results.jsonl` to `scores.json` and `v1/` to `round-1/` in the folder where his tuning loop saves its runs. It looks like harmless housekeeping.

In eval hill-climbing, the loop of running an eval, changing the app and rerunning, those names carry meaning. The report generator reads the `.claude/hillclimb/<flow>/` tree directly, so the layout's file names and field names are an exact contract and not a suggestion. He should keep them as specified:

```
.claude/hillclimb/<flow>/
  _state.json
  baseline/
    results.jsonl
    summary.json
    traces/<id>_rep<k>.json
  v1/
    change.md
    change.patch
```

There is limited tolerance on input: in `results.jsonl`, `prompt_id` may also be spelled `id` or `case_id`. The working directory itself can also sit wherever fits the repository.